AI summaries, docs, recordings, and whiteboards are four kinds of Zoom meeting assets that a Claude user can retrieve through a marketplace connector. The same connector finds meetings from a search phrased in natural language, so a request in everyday wording is enough to look through a user's Zoom meetings. Both abilities, plain-language search and asset retrieval, are described on the Claude marketplace page for Zoom for Claude.